A business that wants Anthropic's platform to run the agent loop and keep the session for its back-office agent, while the skills, prompt and tool contracts still come from repository files, has a ready layout in anthropics/commerce-agents. The merchant agent there can be deployed as a hosted agent on the Managed Agents API (beta), one of three runtimes alongside the Messages API and the Claude Agent SDK. The files for this hosted version are in `merchant-agent/managed-agents`.